Kofi is a freelancer building a recipe chatbot on AWS. He heard that a special kind of identifier lets his requests reach Claude whichever region he connects from, so he opened the main model catalog in the console and copied the ID shown there. He wonders whether he took the right value.

He took the plain model ID. What he wants is an inference profile ID, which makes Amazon Bedrock route a request automatically to a region hosting the model. A plain model ID fails when the model isn't present in the region he connects to.

In the AWS Bedrock console, Kofi opens "Cross-region inference". That page lists the inference profiles with a copy button next to each profile ID. He copies the one for his model and uses it as `modelId` in his requests. For Claude Haiku 4.5 the value is `us.anthropic.claude-haiku-4-5-20251001-v1:0`.